**`CLAUDE_CODE_PROVIDER_MANAGED_BY_HOST` and provider routing**

`CLAUDE_CODE_PROVIDER_MANAGED_BY_HOST` is an environment variable set by host platforms, meaning products that embed Claude Code and manage model provider routing on its behalf. With it set, Claude Code disregards the provider-selection, endpoint, and authentication variables found in settings files. Examples include `CLAUDE_CODE_USE_BEDROCK`, `ANTHROPIC_BASE_URL`, and `ANTHROPIC_API_KEY`. The purpose is to keep user settings from overriding the routing that the host has arranged.